**Q: My customer's agent runs on `claude-sonnet-4-6`. I was told workload authorization grants need a Claude 5 model. True?**

No, `claude-sonnet-4-6` is supported. Workload authorization grants, the beta feature (available by request on the Claude API) that lets agents in Claude Managed Agents get an access token for your MCP server under their own identity, work with a wide range of models. Supported ones include:

- `claude-fable-5-2`, `claude-mythos-5-2` and `claude-mythos-preview`
- `claude-opus-5-6`, `claude-sonnet-5-6` and `claude-haiku-5-5`
- `claude-haiku-4-5-20251001`
- `claude-opus-4-8`, `claude-opus-4-7`, `claude-opus-4-6`, `claude-sonnet-4-6` and `claude-opus-4-5-20251101`

Earlier Claude 5 releases such as `claude-opus-5` and `claude-sonnet-5` are supported too.